**How to change Claude's effort level partway through a conversation**

Effort is the Claude Messages API control for how many tokens Claude spends on a response. A conversation can start at one level and continue at another, and there are two methods. They differ in what happens to the prompt cache, the stored prefixes from earlier turns that prompt caching lets later requests reuse.

*Method 1: per-message effort.* Add a `system` message to the `messages` array that sets the new level. The prompt cache is kept. This method works only on models that support per-message effort.

*Method 2: a new top-level value.* Send a different `output_config.effort` on the next request. The top-level value covers the entire request, and it shapes the rendered prompt. A change between requests can therefore invalidate all or part of the cache.

To choose between them:

1. Check whether the application depends on prompt caching over the session.
2. If it does, check whether the model supports per-message effort. When it does, use method 1 and leave the top-level value alone.
3. If the session is long, relies on caching and runs on a model without per-message effort, do not vary the level. Select one at the start and send the same top-level `output_config.effort` on every request.
4. If caching is not a concern, method 2 needs nothing more than the new value on the next request.